**So our support categories are written as conditions, kind of "if the ticket is about this situation, it goes here," and word matching keeps missing the point. Would Claude cope with rules like that?**

Rules that depend on meaning are a good match for ticket routing on the Claude API. Claude excels at applying underlying rules when classes are defined by conditions rather than by examples, which describes your setup. Traditional ML approaches often rely on simple pattern matching or on bag-of-words models, which represent text by the words it contains. When your classification rules rest on semantic understanding, that is, on what the ticket means, treat it as a key indicator for choosing a large language model such as Claude over a traditional ML classifier.